**Scope of thinking with tool use**

Thinking with tool use, meaning Claude's reasoning feature running inside a Claude API tool loop, covers more than returning blocks to Claude. Three further subjects belong to it. One is changes that are made during a turn. Another is tool choice. The last is placement, that is, where in the loop thinking appears. A developer who has the send-back step working should review these three as well when building the loop.